In a code review for a dog-walking scheduler, a reviewer notices two similar names in the Claude setup and asks which one the field should be declared as. The author had guessed.

The Anthropic Java SDK gives the two names different jobs. `AnthropicClient`, from the package `com.anthropic.client`, is the type that the variable holds. `AnthropicOkHttpClient`, from `com.anthropic.client.okhttp`, is what creates the client, through `fromEnv()` or `builder()`.

```java
import com.anthropic.client.AnthropicClient;
import com.anthropic.client.okhttp.AnthropicOkHttpClient;

AnthropicClient client = AnthropicOkHttpClient.fromEnv();
```

`AnthropicOkHttpClient` comes from the `anthropic-java` artifact (group `com.anthropic`), so that dependency stays in the build even when add-on artifacts are installed. The scheduler should create this client once and share it across the application, because every client carries its own connection pool and thread pools.